**Open workflow runs block agent updates**

A workflow run that is open, whether running or paused, prevents updates to the agent of a Claude Managed Agents session (beta). The update returns a 400 error even when the session's status is `idle`. Interrupting the session leaves the run open, so the update fails afterward too. Two actions clear the block: sending a `user.message` that asks the agent to stop its runs, or waiting until every run has ended.